**Does the Descope plugin's skill for custom React screens only work if the Descope MCP Server is connected?**

No. The `descope-byos-builder` skill in the Descope plugin for Claude has two ways to get the flow JSON that it reads. When the Descope MCP Server is connected, the skill reads the flow JSON through it. Otherwise it works from Console exports. The skill's purpose is building React "Bring Your Own Screen" (BYOS) custom UI on top of a Descope flow, so a developer without the MCP connection can still use it by supplying the flow as a Console export.